Arjun's proposal touches several parts of the Model Context Protocol (MCP) project and would alter the specification. He drafts a note to the project's founders, assuming that anything this large is theirs to decide.

Under MCP's escalation rules, this kind of matter belongs to the Core Maintainers, who provide project-wide technical leadership. They act on escalation, on cross-cutting questions, and where a process requires them, such as specification changes and Maintainer approval. Arjun's proposal is both cross-cutting and a specification change.

Lead Maintainers, who hold the founding role, have a narrower trigger. They act only on contested governance decisions or when Core Maintainers cannot reach a decision. Arjun should expect the Core Maintainers to decide on his proposal, and a Lead Maintainer would step in if they cannot reach a decision.